For opening URLs in a Zoom Virtual Agent iOS integration, the preferred approach is DOM links and `window.open` with delegate-driven routing. Command-based URL opening still has a place, but only as a fallback. The command in question is `openURL`, which the partner-built Zoom plugin's iOS troubleshooting guide for its virtual-agent skill labels deprecated. That plugin, which helps Claude plan, build and debug Zoom integrations, is part of Anthropic's knowledge-work-plugins repository.